**Question.** Hey all! One endpoint in our Ruby app is about to try a Claude API beta feature, and that endpoint streams. The rest of the app calls `client.messages.stream`. Same method, or is there a separate path for beta stuff?

**Answer.** There is a separate path. With the Anthropic Ruby SDK, a streamed request that needs beta features uses `client.beta.messages.stream(..., betas: [...])` in place of `client.messages.stream`, and the `betas:` array is where the betas go.

Only the call that opens the stream changes. The helpers are the same on both, so your reading code carries over:

```ruby
stream.text.each { |text| print(text) }
message = stream.accumulated_message
puts message.usage.output_tokens
```

The ordering rule carries over too: read `stream.text` before `stream.accumulated_message`, because a consumed stream yields no text.